Users, owners of clients and servers, and SDK builders would all have faced needless churn if the Model Context Protocol (MCP) had dropped Roots, Sampling and Logging overnight, since the features, though little adopted, still had active use. A period of deprecation was meant to minimize that impact by giving everyone time to move away on their own schedule. That reasoning led SEP-2577, created on 2026-04-14, to prefer a deprecation window to immediate removal.